Anyone planning to cancel or downgrade a paid Claude plan should know that an unused grant of restored Fable usage from the Claude Fable 5.2 launch won't remain available after the change. It can't be exchanged for money, since it carries no cash value, and transferring it to someone else isn't possible. Fraud, abuse, or a violation of Anthropic's terms may lead to its removal. These conditions apply to every Fable limit reset in the launch offers.